`norm` and `prf` are the two Python scoring helpers in the Claude Cookbook knowledge graph guide. `norm` lowercases and strips an entity name, then looks it up in `ALIASES`, a dictionary mapping name variants to the names in the hand-labeled gold set. `prf` takes a predicted set and a gold set of names and returns precision, recall and F1.

```python
def norm(name: str) -> str:
    lower = name.lower().strip()
    return ALIASES.get(lower, lower)

def prf(predicted: set, gold: set) -> tuple[float, float, float]:
    tp = len(predicted & gold)
    p = tp / len(predicted) if predicted else 0.0
    r = tp / len(gold) if gold else 0.0
    f1 = 2 * p * r / (p + r) if (p + r) else 0.0
    return p, r, f1
```